**I was told a Claude Managed Agents session is limited to one mounted GitHub repository. True?**

That's mistaken. The `resources` array of the beta method `client.beta.sessions.create` can list several `github_repository` entries, and one session mounts them all. Every entry carries its own `url`, `mount_path` and `authorization_token`. In Ruby, two repositories look like this:

```ruby
resources = [
  {
    type: "github_repository",
    url: "https://github.com/org/frontend",
    mount_path: "/workspace/frontend",
    authorization_token: "ghp_your_github_token"
  },
  {
    type: "github_repository",
    url: "https://github.com/org/backend",
    mount_path: "/workspace/backend",
    authorization_token: "ghp_your_github_token"
  }
]
```

Pass the array as `resources: resources` when you create the session. The frontend code is then mounted at `/workspace/frontend` and the backend code at `/workspace/backend`. This example repeats the same token, but it's still written on each entry.